# Code Review: A Syntax Grader That Ignores the Test Case's Format

**Submission.** A Python evaluation modeled on the Claude Academy course "Claude with Google Cloud's Vertex AI". Its dataset mixes Python, JSON and regex tasks, but every output goes to the same validator.

```python
def grade_syntax(output, test_case):
    return validate_json(output)
```

**Comment 1: the dataset does not say what to expect.** A code grader can only choose a validator if each test case names its expected output in a `format` field:

```json
{
    "task": "Create a Python function to validate an AWS IAM username",
    "format": "python"
}
```

Hand editing is unnecessary. Add the field to the example output structure in the dataset generation prompt, and it is included automatically.

**Comment 2: each format needs its own parser.** `validate_json` is right for JSON alone: it calls `json.loads` and treats `json.JSONDecodeError` as failure. A regex is tested by compiling it with `re.compile` and catching `re.error`, and Python is parsed with `ast.parse`.

**Comment 3: dispatch on the field.** The revised version:

```python
import ast
import json
import re

def validate_json(text):
    try:
        json.loads(text.strip())
        return 10
    except json.JSONDecodeError:
        return 0

def validate_python(text):
    try:
        ast.parse(text.strip())
        return 10
    except SyntaxError:
        return 0

def validate_regex(text):
    try:
        re.compile(text.strip())
        return 10
    except re.error:
        return 0

def grade_syntax(output, test_case):
    if test_case["format"] == "json":
        return validate_json(output)
    if test_case["format"] == "python":
        return validate_python(output)
    return validate_regex(output)
```

**Comment 4: note the fallthrough.** Only `"json"` and `"python"` are matched explicitly. Any other value of `format` reaches `validate_regex`, so those two strings need to be spelled exactly as shown.